**How many cores for a workflow-heavy self-hosted Claude Managed Agents server?**

Plan on 4 vCPUs per server, provided that your dynamic workflow runs often get near 128 workflow agents at once. Dynamic workflows (in beta) let an agent write a script that starts many agents, and the server runs that script in the background as a workflow run. The number 128 is how many workflow agents one server runs at once when `scheduler.max_concurrent_turns` has its default value.

For a Kubernetes deployment, the CPU amount goes in `requests.cpu`, under `server.resources` in the server values file. For Docker Compose, pick a host of the right size instead. The matching memory recommendation is 8 GiB, with 1 GiB more when the Files API is in use.